How does a program know the assistant has finished looking things up? A bookbindery's developer told it to end with the word DONE and searches each reply for that word, which fails whenever the word is left out.

The Claude API already reports this in `response.stop_reason`. In a Python tool loop, the value `"tool_use"` means the response contains calls to run. Any other value ends the loop.

```python
while True:
    response = send()  # one client.messages.create request
    messages.append({"role": "assistant", "content": response.content})
    if response.stop_reason != "tool_use":
        break
    # run the calls and append their results
```

Order matters in these lines, which follow Anthropic's inventory agent for `claude-opus-5-6` with adaptive thinking. The assistant response is appended before the check, so the last response, the one with the answer, also lands in `messages` and is there when the binder asks a follow-up question.